**Shortening the candidate list for free**

Nine candidate configurations are listed on the whiteboard of a team that tags news photos' captions with Claude, and evaluating all of them would use up the month's testing budget. Someone suggests dropping a few by gut feeling.

A Claude cost-reduction search has a better filter: paper arithmetic with the rate card, the list of token prices for each model. It is done before any money goes to eval runs. The team works out what each candidate would cost at the pricing basis stated for the search (which price sheet, cache-adjusted or flat, promo or standard) and sets that beside the cost of the current setup. A configuration that cannot come out cheaper on paper is crossed off. Whole configurations can be excluded this way with zero eval runs, and the budget goes to the remaining ones.